**My understanding is that the Ideals plugin lets Claude look at activity logs but not export them, and has nothing for questions. Correct?**

Both parts are mistaken. The Ideals plugin's tool list in the Claude marketplace has two activity log tools: `get_activity_logs` and `export_activity_logs`. Export is therefore covered as well as retrieval, and together they match the listing's statement that the plugin can track project activity in an Ideals data room. Questions are covered too, by a pair of tools named `ask_question` and `answer_question`, one for each side of an exchange. All four sit in the same list as the plugin's project, user, group, folder and document tools.